At a public library terminal, Wen has just finished checking which devices are logged in to her Claude account, and her booked time is nearly over. She wants to sign out of this very computer without leaving the page she has open.

Claude's Active sessions list, under Settings > Account, covers the device in use as well as remote ones. Wen finds the session marked Current, clicks its three-dot menu (⋮), selects "Log out," and confirms her choice. The result is the same as logging out from Claude's main menu, so either route would do. In the updated Settings layout she would find the list under the heading "Where you're logged in."